Before her sales team adds an email-checking tool to Claude, an IT administrator named Mei-Ling wants a plain inventory. She asks what pieces come with it and which outside address it talks to.

For the MailProbe plugin, the Claude marketplace page answers under the heading "What's included", where two components appear. The first is Mailprobe, a connection, and its entry reads "Connects to api.mailprobe.dev". That hostname answers her question about the outside address. The second component is a skill named `mailprobe`, written in lowercase, whose description opens with "Verify email addresses with the MailProbe tools." The rest of that description says which user requests the skill is meant for.

Mei-Ling's inventory for MailProbe therefore has two lines: the Mailprobe connection to `api.mailprobe.dev` and the `mailprobe` skill for verifying email addresses.